**Decision Guide: Should Step 3 of the clinical-trial-protocol Skill Run?**

Step 3 of the clinical-trial-protocol skill (in Anthropic's anthropics/healthcare repository) produces one new file, `waypoints/03_protocol_intervention.md`. The file contains only protocol Sections 6-7, on the study intervention and on discontinuation or withdrawal, and is about 1,200 lines long. The skill tells Claude how to respond to four situations that interrupt this work.

**Is Step 2 unfinished?** Claude checks `step_2_status` in `waypoints/02_protocol_metadata.json`. If Step 2 is not completed, Claude shows an error with the current status and asks the user to complete Step 2 first.

**Is the foundation file missing?** Without Step 2's output, Claude displays:

```
Error: Protocol foundation file not found.
Expected: waypoints/02_protocol_foundation.md

Please run Step 2 first to create the protocol foundation.
```

**Did the user decline the intervention details?** Claude reports that they were skipped at the user's request. Step 3 stays incomplete, and the user can come back to it later.

**Has Step 3 already run?** When the metadata shows `step_3_status` as "completed", Claude warns the user and offers a choice:

```
Warning: Phase 3 appears to be already completed.
Metadata shows: step_3_status = "completed"

Would you like to:
  1. Skip Step 3 and continue to Phase 4
  2. Regenerate Step 3 (will overwrite Sections 6-7)
  3. Exit
```

In this message, "Phase 3" and "Phase 4" refer to the skill's third and fourth steps. The second option overwrites the existing Sections 6-7, while the first moves ahead and the third stops.